**Q: I figured I can't use the contract feature in Claude's Small Business plugin because we don't have Docusign. True?**

Not true. The `contract-review` skill requires no connectors at all, and Docusign and Gmail are both optional. It reads a contract and gives you three things: a summary in plain English, a list of red flags, and a marked-up redline.

What you do need is the plugin itself, which is available on Pro, Max, Ultra, Team, and Enterprise plans in Claude on the web or the desktop app. After adding it, type `/` in the chat bar and pick the skill, or ask Claude in ordinary words to review the contract.